After nearly running out of his best-selling jars, a candle maker looks at the low shelf and starts another purchase, unsure whether the last one has arrived yet.

This is what the inventory-planner skill in Anthropic's small-business plugin calls the classic double-buy: two orders for the same item three weeks apart, usually right after a stockout scare, when the owner is paying attention. The cause is forgetting what is already on order. The skill's bad example sees 38 on hand and a target of 258, and orders 240. Its good example subtracts both on-hand and inbound units from the target, rounds the remainder up to full cases, and asks the owner to flag a wrong inbound figure:

```
On hand 38, 160 already inbound from the 3/2 order, target 258 total.
That leaves 60 — 2 cases of 40, so 80 units. If that inbound number is
wrong tell me, it changes this.
```